**Ticket says "upgrade our Anthropic org to the Google Cloud version." How should I break that down?**

Reword the ticket first, because no such upgrade exists. An existing Anthropic organization, even one you use with the Claude API directly, can't be converted into an organization for Claude Models on Google Cloud (Anthropic managed). The work is a cutover to a new organization, and it splits into five subtasks:

1. Create the new organization by completing account setup.
2. Recreate access and configuration.
3. Plan for stored resources.
4. Update the integration, checking feature support for what your code uses.
5. Shift traffic.

Give the third item real attention: files, skills, batches, and Claude Managed Agents resources stay in the existing organization.